**Which event loop to copy for a self-hosted session**

If no worker takes a `bash` call for about 3 minutes, a session on a self-hosted Claude Managed Agents server pauses until a worker returns the result, and then the turn resumes. A client that hangs up at the pause misses the rest. The hosted Session event stream guide's first example closes at every pause, so it's the wrong starting point. With the Python SDK, leave the loop on a `session.status_idle` event only under this condition, and keep reading on `requires_action`:

```python
if event.stop_reason.type != "requires_action":
    break
```